`~~chat` is the placeholder that the legal plugin in Anthropic's knowledge-work-plugins repository uses for the chat tool a user connects. Slack is the MCP server included for this category. Microsoft Teams appears in the plugin's connector table as another option, in keeping with the plugin's rule that any MCP server in a category works.